**Asking about a failed build without pasting the log**

When a build fails in VS Code's integrated terminal, copying the output into a prompt is unnecessary if you use version 2.1.339 or later of the Claude Code VS Code extension. From the chat panel, where you converse with Claude, a question about the failure is enough, because Claude can look up the commands you ran and the files open in your editor.

Keep in mind what a terminal may have printed. Secrets and the contents of files you meant to keep from Claude can appear there. Likely secrets get masked by the extension, though not every one is caught.